**We have two services on Claude Sonnet 5.5, one on adaptive thinking and one on `between_tools`. Can they share one `thinking` config for progress summaries?**

No, the two thinking types need different requests. For the adaptive thinking service, set `display` to `"updates"` and send the `thinking-display-updates-2026-08-18` beta in the `anthropic-beta` header.

For the `between_tools` service, which runs without up-front thinking, the progress-update `thinking` blocks already contain their summaries. Send only the type:

```text
thinking: {"type": "between_tools"}
```

Adding `display` there returns a 400 error, as does any `thinking` field other than `type`. Both services can share the rendering logic: show each `thinking` block that has text, since those blocks summarize the notes that Claude Sonnet 5.5 writes between tool calls.